**Q: First week with a paid Claude account. Where do I actually switch to Fable? I found it on my phone but not in Cowork.**

Use the model picker, the control for choosing which model you're talking to. In Claude on the web, Claude Desktop, and Claude Mobile, open it and select "Fable 5.2," "Fable 5.1," or "Fable 5."

Claude Cowork has an extra condition: Claude Fable models work there only when you're on the latest version of Claude Desktop. Since Fable already appears on your phone, an outdated desktop app is the first thing to check. Update Claude Desktop to the latest version, then look for Fable in Cowork again.